**Questions and answers on industry, competitors and risk in initiating-coverage**

These questions concern Task 1 (Company Research) of the initiating-coverage skill, found in the equity-research plugin of Anthropic's financial-services repository.

*Where is an industry's structure examined?* It is the fourth part of Step 5 (Industry Analysis), after defining the industry, sizing the market and researching growth drivers. Defining the industry means giving its NAICS/SIC industry classification, its scope and boundaries, and its related or adjacent industries.

*What does structure include?* Claude looks at fragmentation versus consolidation, barriers to entry, supplier and buyer power, the threat of substitutes, and the regulatory environment.

*How many competitors must be analyzed?* The quality standards require 5-10 specific ones, direct and indirect. Claude assesses relative positioning on key dimensions and identifies the company's advantages and vulnerabilities, using specific data and examples.

*Do competition and regulation also count as risks?* They do. Step 6 (Risk Assessment) lists competitive intensity and regulatory changes as industry/market risks, next to technology disruption and market saturation.

*Which listed risks belong to the company itself?* They are execution risk (can management deliver?), customer concentration, key person dependency, product or technology obsolescence, geographic concentration, and integration risk if there has been recent M&A.

*How do financial and macroeconomic risks differ?* The financial list covers the profitability timeline, funding requirements, debt levels and covenants, and, for an unprofitable company, the cash burn rate. The macroeconomic list covers economic sensitivity (cyclical vs. defensive), interest rate sensitivity, foreign exchange exposure and geopolitical factors.